**Worked Example: Following One Dataset Through the Oracle AIDP Agent**

Suppose a data engineer has a new file of orders to bring into a Spark/Delta lakehouse on Oracle AI Data Platform (AIDP) Workbench. She uses the Oracle AI Data Platform Workbench Engineer Agent, Oracle's plugin for Claude Code. The scenario and the order of steps are illustrative, while each capability comes from the plugin's marketplace listing.

1. **Discovery.** The agent discovers her catalog into what the listing calls a grounding cache.
2. **Compute.** She needs a cluster, and provisioning clusters is among the agent's functions.
3. **Ingestion.** The agent ingests the orders file.
4. **Quality.** It profiles the data and sets quality rules.
5. **Table changes.** She describes in plain English what she wants done with the new orders. According to the listing, the agent turns plain English into accurate Spark SQL. The lifecycle statements that it runs are CREATE, INSERT, UPDATE, DELETE and MERGE.
6. **Pipeline.** To make the load repeatable, she has the agent author a pipeline.
7. **Trouble.** If that pipeline later breaks, the agent can repair it, and it does its debugging via the Spark UI.
8. **Remaining lifecycle work.** OPTIMIZE, VACUUM and time-travel also belong to the lifecycle that the agent runs, so she can request those as well.

The eight steps draw on three parts of the plugin's description: catalog discovery with SQL generation, data engineering from ingestion to debugging, and lifecycle operations.